**Q: A reviewer asked exactly which code and packages produced Figure 2, which I made with Claude Science. Where can I find that?**

Open the figure and select **Details**. For a figure, table or other scientific result, it shows the version, when the result was made, the code behind it and the packages that code used.

The file information depends on where the result was made. Figures, tables and protein structures made in the cloud also list the data files behind them. For figures and tables made on your own computer or server, **Details** lists the files that their code names.